**My workflow run went idle by itself and later flipped back to running**

*Bit puzzled here! I use dynamic workflows in a Claude Managed Agents multiagent session that has a budget. A run emitted an idle event around the time we hit the cap, then a running event after a teammate changed the budget. Is that normal?*

Yes, that pair is how a run reports a budget pause. Each dynamic workflow run that the session budget pauses emits `workflow_run.status_idle`. When the run resumes, it emits `workflow_run.status_running`. Your teammate's change caused the second event: setting the budget above the consumed list cost, or removing it with `"budget": null`, resumes the paused work automatically once the update is accepted. In a run tracker, treat that idle event as a pause and expect the running event to follow a budget update.